`test-fixtures/corpus/threads/INC-2002.md` is a file in Anthropic's oncall-kit repository on GitHub, the On-Call Kit reference implementation for putting Claude in a team's incident channel. It is a test fixture, and its heading says so directly: "INC-2002 — 2026-05-07 (FICTIONAL — test fixture)". The file holds an invented incident-channel thread in which alerts-bot reports `ci-failure-rate` firing and a responder named Priya Shah works the problem. The responder, the date of 2026-05-07 and the incident details are all sample data and do not record a real event.